Who holds the key and bucket determines whether a company offering Enterprise Frontier Safeguards (EFS) on Claude Platform needs to create this customer-traffic workspace at all. When every customer holds both, the company skips it. Otherwise, the Claude Console route takes up to three selections: **Enterprise Frontier Safeguards**, the company's bucket in both storage settings, and the company's key where one is used. They're made after choosing **Create workspace** on the Workspaces page.